A school-bus routing assistant wants Claude Opus 5.5 to explain its plans at length and Claude Sonnet 5.5 to answer dispatchers tersely, within one conversation. Swapping the top-level `system` prompt at each handoff breaks the Claude API's prefix check, since Opus 5.5 verifies that nothing before Sonnet 5.5's thinking blocks has changed.

Keep one shared `system` and append a `role: "system"` message at the handoff. Its text should say that it replaces the previous model's instructions, for example: "These instructions replace the last model's. Answer in two sentences." Anything else that must change mid-conversation, such as a snow-day policy, travels the same way.

The exception is a switch inside a tool loop, say between consecutive map lookups, where Claude Sonnet 5.5 can ignore such messages. For that route, put each model's instructions in the shared `system` prompt from the start, labeled by model.